**Q: I assumed companies mostly keep AI coding agents away from production and only use them for prototypes. Isn't that right?**

No, the survey behind the 2026 State of AI Agents Report found otherwise. Among the organizations surveyed by Anthropic and the research firm Material, 86% deployed agents for production code. A slightly larger share, nearly 90%, used AI to assist with development. Coding led AI adoption in the results, according to Anthropic's December 9, 2025 article "How enterprises are building AI agents in 2026." The survey covered over 500 technical leaders across industries and company sizes.